**Our IT lead thinks that once Claude for Manufacturing publishes dashboards, it can write into SharePoint. Is she correct?**

She is mistaken. Publishing a live dashboard in the Claude for Manufacturing plugin is not a write to M365 or to any system of record. The dashboards go to the Claude artifact store, which belongs to the user's Claude account. The plugin's M365 read-only rule, set out in `artifact-style.md`, stands unchanged. According to the plugin's `live-dashboard.md`, nothing about the dashboards gives a skill a write path into SharePoint, Teams, the ERP, the CMMS or the quality system.